**`display` defaults to omitted on newer Claude models**

`display` is a key inside the Claude API `thinking` object, and its default is omitted on Fable 5/5.1/5.2, Mythos 5/5.1/5.2, Opus 4.7+ and Sonnet 5+. Under that default, `block.thinking`, the reasoning string of a thinking block in the TypeScript SDK's `response.content`, is empty. That result is normal for these models. A request receives thinking text only by opting in with the value `"summarized"`:

```typescript
thinking: { type: "adaptive", display: "summarized" },
```